**Fallback on the Claude API: the declines that don't trigger it**

Fallback on the Claude API sends a refused request to another model, and three kinds of decline don't trigger it:

- Claude declines in its own words. The response is a 200 with ordinary text.
- Input or copyright validation rejects the request. The response is a 400 error.
- A rate limit, overload, or server error occurs. The response is a 429, 529, or 500 error.

None of these is the safety classifier's decline, a 200 with `stop_reason: "refusal"`, which does trigger fallback.